**Is there a Claude plugin for working with Val Town, and what do I get if I install it?**

Yes. The Claude marketplace lists a plugin named Val Town, and its stated purpose is to "Build and deploy on Val Town." The plugin is a bundle with two parts. One part is the Val Town MCP server. The other part is a set of platform skills, meaning skills that cover areas of the Val Town platform such as SQLite, email and OAuth. Because the two are packaged together, installing the Val Town plugin from the Claude marketplace brings in both the MCP server and the platform skills.